One user message can carry both a question and a previously uploaded PDF or text file. The question is a text block, and the file is a second block that holds the ID returned by the Claude Files API (`uploaded.id` below). The file's content is billed as input tokens. In the TypeScript SDK, that second block has type `document`, and its `source` has type `file`.

```typescript
const response = await client.messages.create({
  model: "claude-opus-5-6",
  max_tokens: 16000,
  messages: [
    {
      role: "user",
      content: [
        { type: "text", text: "List the deadlines mentioned in this document." },
        { type: "document", source: { type: "file", file_id: uploaded.id } },
      ],
    },
  ],
});

for (const block of response.content) {
  if (block.type === "text") console.log(block.text);
}
```